**Q: We're wiring an AI agent up to our warehouse. How does Anthropic keep its Slack data bot from failing in confusing ways when it can't connect?**

It documents the connection path in the skill, the markdown instruction file Claude reads. Clement Peng and Lily Zhao of Anthropic's Data Science and Data Engineering team described this in their August 13, 2026 article on deploying Claude Tag as a Slack data analytics agent. Their warehouse skill has a dedicated section on how the agent connects (CLI, direct API, or an MCP server) and how authentication works for each path. The agent can then explain its own constraints and fail cleanly ("I can't reach the warehouse from this surface; here's why") instead of silently querying the wrong project or relaying an auth prompt somewhere it shouldn't be.